Threshold and on-demand are the two supported kinds of compaction on Claude Platform, compaction meaning that older conversation context is replaced by a summary. They are distinguished by who picks the moment. With threshold compaction (beta), the API writes the summary automatically once the conversation reaches a token threshold set on the request. With on-demand compaction, the developer decides when the summary is written.